`client.Messages.New(context.Background(), params)` sends a Claude API request from the Anthropic Go SDK. For adaptive thinking on Claude Opus 5.6, where Claude decides when and how much to reason internally, `params` carries the model ID, `MaxTokens`, a `Thinking` union pointing at an adaptive config, and the messages. The `Display` value opts in to thinking text, which this model omits by default.

```go
adaptive := anthropic.ThinkingConfigAdaptiveParam{Display: anthropic.ThinkingConfigAdaptiveDisplaySummarized}
params := anthropic.MessageNewParams{
    Model:     "claude-opus-5-6",
    MaxTokens: 16000,
    Thinking:  anthropic.ThinkingConfigParamUnion{OfAdaptive: &adaptive},
    Messages: []anthropic.MessageParam{
        anthropic.NewUserMessage(anthropic.NewTextBlock("How many r's in strawberry?")),
    },
}
resp, err := client.Messages.New(context.Background(), params)
```